Claude Opus 5.5 can produce three artifacts, meaning things the person keeps, from a single conversation in which it diagnoses a misunderstanding. The first is an interactive lesson built around the person's own misconception. The second is a workbook that applies the concept to the person's data, which requires attaching that data as a CSV or XLSX export. The third is a concept map that connects the concept forward to related ideas.